A report that runs on a schedule, with nobody present, can only be safe if it changes nothing in the plant's systems of record. Work that would require someone's approval therefore has to stay out of it, so any suggested reschedule is left as a draft for the scheduler and is not put into effect. This reasoning explains why the `morning-plant-pulse` chain in Anthropic's Claude for Manufacturing plugin is read-only, carries zero approval gates by design, and is fit to be scheduled.